When a problem was known and earlier attempts to solve it failed, an invention disclosure shows long-felt need. When prior art predicted the opposite outcome or said the approach would not work, it shows teaching away. An outcome that a person of ordinary skill in the art would not have predicted is an unexpected result. These three favorable signs are the obviousness green flags in Anthropic's invention-intake skill (claude-for-legal repository, ip-legal plugin), whose obviousness step is a screen that never concludes non-obviousness.